Late on a Friday, a platform engineer receives a newly issued compliance key and wants to confirm from a terminal that it works before writing any integration code. One shell command is enough for that check.

The List local sessions endpoint of the Claude Compliance API suits the test, because a bare GET request is a complete call. With the key stored in the environment variable `ANTHROPIC_COMPLIANCE_API_KEY`, he runs:

```bash
curl https://api.anthropic.com/v1/compliance/apps/sessions/local \
    -H 'anthropic-version: 2026-10-21' \
    -H "Authorization: Bearer $ANTHROPIC_COMPLIANCE_API_KEY"
```

The command has three parts: the URL, a version header set to `2026-10-21`, and an `Authorization` header holding the key as a bearer token. The second header uses double quotes so that the shell expands the variable. A working call returns the local sessions in the organizations the key may read, newest first.